A warehouse dashboard written with the Java SDK lists agent sessions with their current state. Minutes after an operator halted the inventory agent, the page began crashing on the line that reads each session's status.

The cause is a change of shape. While an agent on a self-hosted Claude Managed Agents server is paused, every session that hasn't ended returns `status` (`Status` in C# and Go) as an object like the agent's own status, where code would normally see a string. The C#, Java, PHP, Ruby and Rust SDKs can throw an error when code reads that field.

To inspect sessions during the pause, the developer can use this Python SDK code, which reads the field safely:

```python
client = Anthropic()

agent = client.beta.agents.retrieve("agent_local_011CYm1BLqPXpQRk5khsSXrs")
print(agent.to_dict().get("status"))

for session in client.beta.sessions.list(agent_id=agent.id, include_archived=True):
    print(session.id, session.environment_id, session.status)
```